**Refusals and fallback troubleshooting: supported model IDs**

Refusals and fallback troubleshooting for Claude, the set of fixes for empty responses, repeated refusals, and refusals that no fallback retried, lists twelve supported models:

* `claude-fable-5-2`
* `claude-mythos-5-2`
* `claude-fable-5-1`
* `claude-mythos-5-1`
* `claude-fable-5`
* `claude-mythos-5`
* `claude-opus-5-6`
* `claude-opus-5-5`
* `claude-opus-5`
* `claude-sonnet-5-6`
* `claude-sonnet-5-5`
* `claude-haiku-5-5`